Managed Agents and the Messages API, two Claude Platform products, treat prompt caching (reuse of an already processed prompt prefix) in opposite ways. The Messages API caches only when a request opts in with `cache_control`, either at the top level or on blocks. In Managed Agents the feature is always on. Its cache entries have a 5-minute lifetime by default, and the session's usage shows both cache reads and cache writes.